Skills in Anthropic's Sales plugin (from the anthropics/knowledge-work-plugins repository) can be triggered in two ways. A skill runs when the user's request matches it, or the user can call it directly by name with the `/sales:` prefix. The `call-summary` skill, for example, is invoked by name like this:

```
/sales:call-summary
```